# Version numbers around Claude Desktop v19.56994.1: a reference timeline

Each Claude Desktop release bundles a Claude Code version, and some settings behave differently depending on the app version. These are the numbers that mattered in late December 2026.

| Claude Desktop | Date | Bundled Claude Code | Notes listed under |
|---|---|---|---|
| v19.56994.0 | 2026-12-22 | 2.1.354 | v19.56994.1 |
| v19.56994.1 | 2026-12-22 | 2.1.355 | v19.56994.1 |
| v20.3155.0 | 2026-12-24 | 2.1.358 | v20.3155.1 |

Some computers received v19.56994.0 first. The remaining points were all reported for v19.56994.1.

**2.1.355** became the Claude Code version that SSH hosts needed. Anyone who installed Claude Code on those hosts by hand, or served it from a mirror of their own, had to add it ahead of the update, since sessions there might not start otherwise.

**19.39161.1** is the release whose SSH helper v19.56994.1 still used.

**19.28495.0** is the line for renamed settings in third-party (3P) deployments. Earlier versions read only an old name such as `coworkEgressAllowedHosts`, not the newer `allowedEgressHosts`. The Setup window's macOS and Windows exports and the policy templates therefore began to carry both names, whose values must be kept the same.

**4.16336.0** and later versions have ignored `chatAdvancedFileAnalysisEnabled` since December 17, 2026. v19.56994.1 removed that 3P setting as a breaking change, `desktopHome` having replaced it.

Updating itself changed on Windows as well. Claude began starting long jobs in local Code sessions differently, so that automatic updates wait for them instead of ending them.